To create agents, environments and sessions for Claude Managed Agents from TypeScript, a project needs Anthropic's TypeScript SDK. Running `npm install @anthropic-ai/sdk` adds it, and the line `import Anthropic from "@anthropic-ai/sdk";` brings in the client. A developer looking for the Managed Agents calls finds them one level below the client, in `client.beta`. The three creation calls there are `client.beta.environments.create`, `client.beta.agents.create` and `client.beta.sessions.create`.